A developer with an error message to debug, a writer who wants to screenshot a page mid-browse and ask about it, someone needing a fast answer without switching apps, and a person thinking aloud while moving around all want Claude's help without losing their flow. On a Mac, Claude Desktop serves these cases with quick entry. It needs macOS 12 or later, and hands-free brainstorming through voice dictation needs macOS 14 or later.